No payment and no account are required for one of the flight-planning plugins in the Claude marketplace, according to that plugin's listing, which also describes it as public. The plugin in question is Airfield Directory. It serves general aviation (GA) pilots with airfield search, live weather, landing fees, fuel prices, community pilot reports and airfield webcams.